To avoid timeouts in large organizations, wallet data should be pulled from TRES Finance in two GraphQL queries instead of one. The first covers only wallets and their balances and leaves positions out. The reason is that `internalAccount` times out for large organizations when `balances` and `positions` are requested in the same call. This warning and the split both come from `tres-asset-balance-validation`, a skill in the TRES Finance plugin for Claude Code.